One tool, named `chat`, makes up the whole tool list of the Claude marketplace connector that lets AppFolio users operate their portfolio directly from Claude. Anyone checking which tools the connector lists will find only that name. The connector with this single-tool listing is AppFolio Realm-X.